Some steps in preparing computers for Cowork in Claude Desktop under the Claude Enterprise HIPAA configuration depend on someone with a particular role, so the IT or security administrator should line them up early. The Claude Desktop policy needs the organization ID. Limiting network access for Cowork shell commands needs the Cowork network setting. After the configuration is applied, someone has to check that Cowork is on. Each of those three needs an Owner of the Claude organization.